**Q: Our team writes Temporal workers in Go, and one newer service is in Rust. My understanding is that the Temporal plugin for Claude handles both languages. Is that correct?**

Yes, both are on the list. The relevant piece of the Temporal plugin is the `temporal-developer` skill, which is for developing, debugging and managing Temporal applications across seven named languages and platforms: Python, TypeScript, Go, Java, .NET, Ruby and Rust. According to the plugin's Claude marketplace listing, the skill is meant for when a user is building workflows, activities or workers with a Temporal SDK (software development kit). Writing workers in Go or Rust with a Temporal SDK fits that description directly.